**Making Claude stop at a marker of your choice**

Generation in the beta Messages API normally runs until the turn is complete, which the response reports as `stop_reason: "end_turn"`. An application can also halt output at text it chooses, such as a delimiter. The response then shows `stop_reason: "stop_sequence"`, and the matched text appears in the `stop_sequence` value. The markers are supplied as an array of strings in the `stop_sequences` request parameter.

Request:

```json
"stop_sequences": ["</answer>"]
```

Response fields on a match:

```json
"stop_reason": "stop_sequence",
"stop_sequence": "</answer>"
```